Five freelancers share a workspace with the engineer who runs a wedding venue's live quoting agent on the Claude API. They often revise the uploaded pricing instructions, and the engineer wants couples to see only revisions she has approved.

Those instructions are a custom Agent Skill, a folder of instructions and scripts listed in the `container` parameter of a Messages API request. Each entry has an optional `version` field. When it is left out or set to `"latest"`, the request runs the Skill's newest version, which means that an upload by anyone in the workspace immediately alters what the production agent does.

The recommended production setup is to pin a specific version, such as `"skver_01AbCdEfGhIjKlMnOpQrStUv"`. With a pinned version, Skill updates never change deployed behavior: the freelancers can keep publishing, and the live agent moves forward only when the engineer edits the `version` value herself.